Ravi, a computer science student, has just installed a plugin to help him connect his library's book catalog to Claude for a course project. Now he is looking at an empty prompt and does not know what to type first.

The plugin is MCP Server Dev from the Claude plugin marketplace, and its guided workflow for building an MCP (Model Context Protocol) server can be started in two ways. Ravi can invoke the entry skill directly:

```
/mcp-server-dev:build-mcp-server
```

Or he can ask in plain words: "help me build an MCP server". Either one begins the guided workflow of `build-mcp-server`, which opens by interrogating his use case and then moves through a deployment model, a tool-design pattern, a framework, and scaffolding the project.